Halfway through a long afternoon of work, a data analyst finds that her Cowork session has stopped writing files because the virtual machine it runs on has no disk space left. She wants to get going again, and she would like this not to happen a second time.

A plugin on the Claude marketplace addresses both wishes. It is called Vm Disk Cleanup, and it is listed at claude.com/marketplace/plugins/vm-disk-cleanup. According to its listing, it prevents disk-full errors and also recovers from them, in two settings: Cowork session VMs and Claude Code environments. Her case falls under the first setting, and the recovery half of that claim is what she needs today. To get it, she opens the listing page and selects "Add to Claude."